**`BetaNodeFilePolicy` (TypeScript SDK)**

`BetaNodeFilePolicy` comes from `"@anthropic-ai/sdk/helpers/beta/toolsets/node"` and sets the upload and download directories for the beta browser toolset in Anthropic's TypeScript SDK. Its options are `uploadRoots`, `downloadDir` and `exposeDownloadPaths`. In the code, `MyBrowser` is a driver of yours that implements `file_upload`, `urlPolicy` is your `navigate` check, and `makeConfirm()` is your function that returns the approval callable `file_upload` requires.

```typescript
import { BetaNodeFilePolicy } from "@anthropic-ai/sdk/helpers/beta/toolsets/node";

const browser = new MyBrowser(backend, {
  configs: { file_upload: { enabled: true } },
  confirm: makeConfirm(),
  urlPolicy,
  filePolicy: new BetaNodeFilePolicy({
    uploadRoots: ["/task/uploads"],
    downloadDir: "/task/downloads",
    exposeDownloadPaths: false
  })
});
```